An environment in Claude Managed Agents (beta) defines the sandbox where an agent runs. The Python SDK creates one through `client.beta.environments.create`, and `"type": "cloud"` in its `config` selects an Anthropic-managed cloud sandbox:

```python
environment = client.beta.environments.create(
    name="quickstart-env",
    config={
        "type": "cloud",
        "networking": {"type": "limited", "allow_package_managers": True},
    },
)
```

This example also sets `limited` networking with package managers allowed. The alternative to a cloud environment is a self-hosted sandbox, which runs tools on the developer's own infrastructure.